**Limits of `user.tool_confirmation`: it cannot undo an `auto` denial**

`user.tool_confirmation` is how a Claude Managed Agents client allows or denies a tool call that is waiting for approval. It is valid only when the call's event has `evaluated_permission` (the outcome of the permission check) equal to `"ask"`. Sending it for any other event produces a 400. That rule covers calls the server denied under the `auto` policy, where the server evaluates each call: such a denial is final, and the client has no override for it.